Before letting Claude Code tune a returns-and-refunds bot, its developer wants to know what results automated tuning has really produced. Anthropic tested the Claude API skill's `cost-optimize` and `hillclimb` commands on tau2-bench retail, all on earlier models.

The cache breakpoints that `/claude-api cost-optimize` produced lowered cost per task, and the pass rate fell by less than the spread between identical runs.

Two `/claude-api hillclimb` searches had mixed outcomes. The first began from Claude Opus 5 and saved by lowering effort and moving down a tier, reaching Claude Sonnet 5 at `low`, 61% cheaper and within 2 points. Its prompt edits brought no durable gain. Its pass rate stayed inside the preset band by a fraction of a task and finished below the search's own stricter floor. The second search, started from the lower-cost model at default effort, kept nothing.

The refunds bot may see either outcome.